Viktor wrote a skill that looks up dozens of customer records one at a time. It works in daily use, but under test the run stops partway with a zero score, even though the stand-in for the records tool answered every earlier call correctly.

The run's reason in Claude Code's `claude plugin eval` is "mock call budget exceeded". Eval runs use mocks instead of a plugin's real MCP servers by default, and all `type: agent` mocks in a run share one call budget of four times the case's `max_turns`. A call past that budget aborts the run with score 0.

For a skill that makes many calls to agent mocks, the fix is to raise `max_turns` in the case. The default of 10 turns allows 40 calls, so a skill that makes 60 calls needs `max_turns` of at least 15. The `mock budget` progress line shows the resulting budget.